**Q: Does the escalation status block eat into the word limit in the commercial-legal stakeholder-summary skill?**

A: It does not. The stakeholder-summary skill in Anthropic's claude-for-legal repository exempts the escalation reconciliation block from its 200-word cap. That block is the short status note reporting how many of the approvers named in a contract review have been routed, followed by a list of any who have not. The skill classes it as "housekeeping, not narrative", which is why its words aren't counted. The exemption covers only that block. The length cap still applies to the summary body, so a long list of unrouted approvers gives no extra room to the paragraphs written for the stakeholder.